**Incident notes: token counting fails after a model ID change**

*What happened.* A Python service moved from Claude Opus 4.8 to `claude-opus-5-6` by changing only the model ID. It counts tokens before each call, and that step began to fail with a 400 error:

```text
tool_choice: type "tool" and "any" are not supported for this model.
```

*Cause.* The service forced a tool call with `tool_choice={"type": "tool", "name": "get_weather"}`. Claude Opus 5.6 rejects both forcing types, `tool` and `any`, and the rejection extends to the token counting endpoint. Code coming from Claude Opus 5, 4.7, 4.6, 4.5, 4.1, or Claude Sonnet 5 breaks the same way.

*Fix.* The replacement is `auto` together with strict tool use or structured outputs, plus a prompt that says when the tool applies. With the Python SDK:

```python
client.messages.create(
    model="claude-opus-5-6",
    max_tokens=1024,
    tools=[{**tool, "strict": True} for tool in tools],
    tool_choice={"type": "auto"},
    messages=[
        {
            "role": "user",
            "content": "What is the weather in Paris? Use the get_weather tool.",
        }
    ],
)
```

*Follow-up work.*

1. The list comprehension marks every tool strict. Narrow it so that `strict: true` goes only on custom tools whose `input_schema` fits the JSON Schema limitations. One such limitation is that every object sets `additionalProperties: false`.
2. Remove nonstandard keywords from the schemas of strict tools.
3. Add handling for output that fails the schema.
4. Add a branch for responses with no `tool_use` block, because under `auto` Claude Opus 5.6 might not call the tool.